**One of my Etsy orders had a much bigger fee than I expected, and I think it was Offsite Ads. Am I right that Claude's Etsy pricing plugin can look at that fee specifically?**

Yes. The Product Pricing for Etsy plugin in the Claude marketplace includes a skill named `offsite-ads-check`. Its listing says the skill shows what the Etsy Offsite Ads fee does to the profit of an order, and that it explains the 12% and 15% rates. The description gives three situations for using it: a seller asks about Offsite Ads fees, asks about opting out, or asks why a fee on an order is so high. Your case matches the first and the third.